**New to federation: where do the IDs go when I create the Python client on AWS?**

*I have a federation rule, an organization, a service account and a workspace. How does `anthropic.Anthropic` learn about them?*

They go into a `WorkloadIdentityCredentials` object, passed as `credentials`, along with a function that fetches the AWS STS token:

```python
import os

import anthropic
import boto3
from anthropic import WorkloadIdentityCredentials


def get_sts_web_identity_token() -> str:
    sts = boto3.client("sts", region_name="us-east-1")
    resp = sts.get_web_identity_token(
        Audience=["https://api.anthropic.com"],
        SigningAlgorithm="RS256",
        DurationSeconds=300,
    )
    return resp["WebIdentityToken"]


client = anthropic.Anthropic(
    credentials=WorkloadIdentityCredentials(
        identity_token_provider=get_sts_web_identity_token,
        federation_rule_id=os.environ["ANTHROPIC_FEDERATION_RULE_ID"],
        organization_id=os.environ["ANTHROPIC_ORGANIZATION_ID"],
        service_account_id=os.environ["ANTHROPIC_SERVICE_ACCOUNT_ID"],
        workspace_id=os.environ.get("ANTHROPIC_WORKSPACE_ID"),
    ),
)

message = client.messages.create(
    model="claude-opus-5-6",
    max_tokens=1024,
    messages=[{"role": "user", "content": "Name three AWS regions"}],
)
```

Once Workload Identity Federation is configured this way, Claude API requests such as `messages.create` are written as usual.